The "Tell Claude what to change or remove" box lets you add specific information to Claude's memory. In the new memory experience, Claude's improved version of memory from chats, go to **Settings > Your Claude** and select "Manage" next to **Your memory** to find it. In the older Settings layout, go to **Settings > Memory** instead. Asking Claude in chat is an alternative way to add the information.